Tomás runs a Ruby translation service that reaches Claude on Vertex. His configuration names one specific region, and he would like to point the service at something broader: either the United States as a whole or a worldwide address. He needs to know how old his library can be for each option.

The Anthropic Ruby SDK (anthropic-sdk-ruby) gained these Vertex endpoints many months apart. The global region endpoint has been supported since version 1.2.0, released on 2025-07-18. The US multi-region endpoint arrived in version 1.28.0 on 2026-04-03.

With a release from late 2025, such as 1.16.0, Tomás can use the global endpoint but not the US multi-region one, which requires an upgrade to 1.28.0 or later.